**The WeWeb plugin for Claude: building and styling pages**

WeWeb is a plugin in the Claude marketplace, found at claude.com/marketplace/plugins/weweb under the tagline "Build your WeWeb projects using Claude". Its listing calls the connection WeWeb MCP and says that it lets users use all the features of WeWeb's no-code editor through Claude. The listing then names its tools, which are the individual actions that the plugin makes available to Claude. The tools appear by name only, so the names are the guide to what each one covers.

Three of those names concern the structure of a project's pages. `createPage` refers to the page itself, `addSection` to a section, and `addElements` to elements. The first begins with the verb "create", while the other two begin with "add".

A larger group concerns styling and design, and its six tools fall into three pairs. Two create classes: `createClass` and `createDesignSystemClass`, the second of which names the design system explicitly. Two more are `createDesignSystemTokens`, for the design system's tokens, and `changeDefaultTheme`, for the default theme. The remaining two deal with icons: `activateIconSet` activates an icon set, and `checkIconNames` checks the names of icons.

Read side by side, the two groups separate layout from appearance. Pages, sections and elements each have a tool in the first group, and classes, tokens, the default theme and icons are handled by tools in the second.